# Latency on the Claude API: terms and order of work

Latency, for an application that calls the Claude API, is the time the model needs to process a prompt and generate an output. Several factors shape it. The size of the model is one, the complexity of the prompt is another, and the infrastructure that supports the model and the point of interaction also contributes.

Two measurements come up often when developers discuss latency. **Baseline latency** is the time the model takes to process the prompt and produce the response, leaving input and output tokens per second out of consideration. It offers a general picture of how fast a model is. **Time to first token (TTFT)** starts when the prompt is sent and ends when the model generates the first token of its response. TTFT is especially relevant to applications that use streaming, where the response begins to arrive before it is complete and the aim is an experience that feels responsive.

A developer has three main ways to lower latency: select a faster model that suits the use case, cut the number of tokens in the prompt and the output, and stream the response.

Anthropic advises applying these techniques second. The first job is to engineer a prompt that works well with no constraints on the model or the prompt. A team that starts cutting latency too early might never learn what top performance on its task looks like.